An in-house lawyer at a logistics company keeps getting the same kinds of requests. One team wants to try an AI tool for scheduling, another has a supplier contract that needs reading, and the written AI policy no longer matches what people do day to day. She wants one place to handle all of it.

AI Governance Legal, a plugin in the Claude marketplace, covers those jobs. It triages proposed AI use cases against her registry of use cases. It runs impact assessments across the regimes in scope. It reviews vendor AI terms for two kinds of gap, training-on-data and liability. It also keeps her AI policy current with practice.

To get it, she opens the plugin's page at claude.com/marketplace/plugins/ai-governance-legal and selects "Add to Claude".